Claude has just built Rohan a weighted table comparing three microscopes, and one comes out clearly ahead. He is tempted to order it, yet he suspects the scores depend on guesses about his sample types and budget that he never confirmed.

The Claude Academy course AI Fluency for Scientists (beta) anticipates this. A decision model, the table of criteria, weights and scores, rests on assumptions, so the course recommends a follow-up in the same chat:

```
Prepare a short briefing to help me make this decision. Include the assumptions your model relies on, and the circumstances that, if true, would undermine those assumptions.
```

The briefing tells Rohan what the model assumed and what would make it wrong. Both the table and the briefing inform his choice, and he is the one who makes it.